Status fields and events are what a platform offering Enterprise Frontier Safeguards (EFS) uses to follow where each customer stands. The term covers three things: status values, features, and a status change event. Status is read from `programs.efs` (`Programs.Efs` in C# and Go) on the customer's user profile, where one possible value is `rejected`. A feature that the platform relies on can read `inactive`. The change event is `user_profile.program_status_updated`, shown as **Program status updated** in the Claude Console, and it comes through organization webhooks, available only on Claude Platform.